On a legal-research agent, Priya notices that blended results give loosely related passages as much pull as passages containing the exact case citation a lawyer typed. She wants exact matches to count for more.

Her agent uses the hybrid builder from the Claude Cookbook's MongoDB Atlas recipe for Claude Managed Agents, `build_rank_fusion_pipeline` in Python. It relies on `$rankFusion` (MongoDB 8.0 or later), which merges a "vector" pipeline and a "lexical" pipeline by reciprocal rank. As written, each input pipeline has a uniform weight of 1, so neither side is favored. To tilt the fusion, she adds a combination setting to the `$rankFusion` stage:

```python
"combination": {"weights": {"vector": w, "lexical": w}}
```

Each `w` stands for a number she chooses, and the keys match the pipeline names under `input.pipelines`. Weighting "lexical" above "vector" biases results toward keyword matches, while the reverse leans toward semantic ones.